**Q: Regular expressions give me a headache, honestly. Can a hookify rule do simpler matching, like "includes this word" or "ends with this"?**

It can, through the `conditions` format. Each condition in a hookify rule has an `operator` that says how its `pattern` is compared with the chosen `field`. The plugin's writing-hookify-rules skill lists six operators:

- `regex_match`: regex pattern matching
- `contains`: substring check
- `equals`: exact match
- `not_contains`: the substring must not be present
- `starts_with`: prefix check
- `ends_with`: suffix check

For "includes this word", a condition looks like this:

```yaml
conditions:
  - field: new_text
    operator: contains
    pattern: API_KEY
```